**Worked Example: A Sustainability Report in Forest Canopy**

Suppose a team is preparing a sustainability report and wants to style it with Forest Canopy, a theme from the theme-factory skill in Anthropic's `anthropics/skills` repository. Sustainability reports are among the uses the theme file recommends, alongside environmental presentations, outdoor brands, wellness content and organic products.

The palette in `skills/theme-factory/themes/forest-canopy.md` reads:

```
- **Forest Green**: `#2d4a2b` - Primary dark green
- **Sage**: `#7d8471` - Muted green accent
- **Olive**: `#a4ac86` - Light accent color
- **Ivory**: `#faf9f6` - Backgrounds and text
```

Following those roles, the team could begin with Ivory (`#faf9f6`) as the page background. Forest Green (`#2d4a2b`), the primary color, would carry the report's dominant elements, such as a cover panel; Ivory, which the theme also assigns to text, could supply the lettering on that dark panel. For secondary touches, Sage (`#7d8471`) offers a muted green accent and Olive (`#a4ac86`) a lighter one. These placements are one reading of the roles, since the file names roles and does not prescribe layouts.

Type comes next. Every heading, from the report title to chapter names, takes FreeSerif Bold, and the paragraphs beneath them take FreeSans.

The same four hex values and two fonts would carry over unchanged if the team later used the theme for an environmental presentation or an organic product page, both of which appear on the file's list of best uses.